**Grouping a few inputs in a meal plan prompt**

Four short values (an athlete's height, weight, goal and dietary restrictions) are a small amount of input for a prompt that asks Claude to produce a meal plan. Collecting them in one marked group can still make the prompt clearer, because the values then read as a set of details about one person. The content interpolated into a prompt does not have to be massive for this to help. The grouping is done with XML tags, here `<athlete_information>` before the values and `</athlete_information>` after them.